The ib-check-deck skill, Anthropic's investment banking deck checker in the Pitch Agent plugin, tells Claude to lead its report with critical findings. These are number mismatches, factual errors and data contradicting the narrative, the problems that block client delivery. When a deck has no critical findings, Claude is to say so explicitly. In the skill's words, "no number inconsistencies found" is a finding, not an absence of one.